In its Step 0 routing, the Claude for Teachers skill `k12-lesson-differentiation` requires Claude to detect the subject from the lesson or the request and then read the matching reference file:

- math → `references/math.md`
- ELA → `references/ela.md`
- science → `references/science.md`
- social studies → `references/social_studies.md`

Loading the file is mandatory, since it holds the pedagogy for Steps 1 and 3: source-lesson identification, curriculum detection, the eight differentiation rules R1–R8, the document content templates and the differentiation.json mapping.